**How firm a cease-and-desist letter should be**

Whether a demand letter comes out aggressive, measured or conservative depends on two settings in Anthropic's ip-legal plugin. The baseline is `Default posture:`, found under the `## Enforcement posture` heading of the practice profile that the plugin's cold-start interview writes. A single matter can depart from that baseline through an override in its `matter.md`, which takes precedence. Applying these settings is Step 5, "Calibrate to posture", in the send mode of the `/ip-legal:cease-desist` skill in the claude-for-legal repository.